A dynamic workflow run in Claude Managed Agents (beta) is started by the agent, never by a client call. The API has no operation for starting one. The client's part is to describe the work in a `user.message`; the agent then writes the workflow and judges whether the task warrants a run. A user who wants a run can say so in that message, for example: "Start a workflow run to check these 200 sources." This assumes the agent has the `multiagent_20261001` type with `workflows` enabled.